Fixing a Python service, a PHP application and a Java library in one task calls for a dependency tool in each language. An agent in a `cloud` environment of Claude Managed Agents (beta) has them from the start. On the Python side it can choose Poetry, uv or pip. The PHP side runs version 8.3 and uses Composer. The Java side builds with Gradle or Maven on top of OpenJDK 21.